A market-research firm buys its AI access through Microsoft Foundry and is choosing where a new deployment should be hosted. Its analysts' tool reads lengthy industry reports online, and most of each report is irrelevant to the question asked, so the team wants only the useful parts to cost context tokens.

The hosting choice decides this. Claude's web fetch tool retrieves webpages and PDFs, and its newer versions add dynamic filtering: with Claude 4.6 and later models and Claude Mythos Preview, Claude writes and runs code that discards irrelevant content before it reaches the context window. Foundry deployments hosted on Anthropic support all web fetch versions through the Messages API. Deployments hosted on Azure are limited to the basic `web_fetch_20250910`.

With an Anthropic-hosted deployment, the firm can request the latest version:

```json
{"type": "web_fetch_20260318", "name": "web_fetch"}
```